**The `org_discoverability_*` activity types**

Three activity types in the Claude Compliance API begin with `org_discoverability_`, and each one records an admin action on organization discoverability. `org_discoverability_enabled` means an admin enabled it. `org_discoverability_disabled` means an admin disabled it. `org_discoverability_settings_updated` means an admin updated the discoverability settings. All three are returned by `GET /v1/compliance/activities`, as the objects `OrgDiscoverabilityEnabled`, `OrgDiscoverabilityDisabled` and `OrgDiscoverabilitySettingsUpdated`.